Instant compaction is a strategy taught in the Claude Cookbook's "Session memory compaction" recipe (January 2026, Python with the Anthropic SDK). It uses background threading to build session memory, the structured summary that lets a long Claude conversation continue past context limits. Because a background thread has already done that work, the user has no wait when compaction happens. The recipe sets instant compaction beside traditional compaction as two strategies, and it teaches developers to choose between them according to their use case.